A developer wants only one Azure Functions app, a support-ticket summarizer, to be allowed to call the Claude API. The Azure portal shows several GUIDs, and she can't tell which one identifies the app.

With Workload Identity Federation (WIF), she first gives the app a managed identity: open the resource, go to **Identity**, and turn on **System assigned**, or attach a user-assigned identity. Either type works.

The value she needs is the **Object (principal) ID**. It appears as both `sub` and `oid` in the token from Microsoft Entra ID, and the Anthropic federation rule, which checks the token's claims, matches on it.

- The resource's **Identity** page shows it.
- For a user-assigned identity, it is on the managed identity resource's **Overview** page.

Looking among app registrations won't help, because a managed identity has only a service principal in Entra.